A consultant named Tomás will spend a month on unrelated side work and doesn't want it shaping what Claude knows about him. His colleague Wren is changing roles and wants a completely clean slate. Their firm is among the few Team and Enterprise organizations on Claude's legacy memory experience, where clicking the memory toggle to disable it brings up two options.

"Pause memory" suits Tomás. Claude holds on to its existing memory but neither uses it nor creates new memories. The conversations he has during the pause won't be summarized into memory later, even after he turns the feature back on.

Wren's choice is "Reset memory," which permanently deletes all memories, project memories included. After she selects it and clicks "Reset memory," the deletion cannot be undone, and re-enabling memory starts Claude from scratch. The toggle is in Settings > Your Claude (Settings > Capabilities in the older layout).